A solo administrator at a logistics startup has an Admin API key and tries to use it to see which automated accounts belong to a Claude workspace. He wonders why the key does not work for this request:

```
GET /v1/organizations/workspaces/{workspace_id}/service_accounts
```

The Claude API beta endpoints for service account workspace members do not accept Admin API keys. Listing, creating, getting, updating and deleting these members all require an OAuth access token with the `org:admin` scope. That token can come from either of two places. One is this command:

```
ant auth login --scope org:admin
```

The other is a workload identity federation (WIF) rule. He runs the login command with the scope exactly as written and repeats the request with the resulting OAuth access token in place of the key.